Graham, a contractor for a museum, has finished a tool server for the collections database but has not yet been given an Anthropic key. He wants to confirm today that a client can reach his server and see its tools.

The Rust client from the Model Context Protocol (MCP) tutorial "Build an MCP client" allows that, because connecting and listing tools needs no credentials. Only querying the tools with Claude does. When `ANTHROPIC_API_KEY` is unset or empty, the client still connects, lists the server's tools, prints how to set the key and exits instead of failing:

```text
No ANTHROPIC_API_KEY found. To query these tools with Claude, set your API key:
  export ANTHROPIC_API_KEY=your-api-key-here
```

This matches the tutorial's Python and TypeScript clients. Graham runs `cargo run --` followed by his server command and checks the tool list. The chat prompt opens only once a non-empty key is set.